# FAQ: missing details in `/list-agents` while Claude Code is connected to Remote Control

The `/list-agents` command lists the sessions Claude can reach through cross-session messaging. Its output is thinner while the current session has a Remote Control connection.

**Where did the working directories go?**
Normally each local session is listed with its working directory, which helps when same-named sessions run in different directories. During a Remote Control connection, Claude Code omits those directories.

**Why does a row read `(unnamed session)`?**
While connected, Claude Code leaves out every session name that it can't attribute to a person. A row that loses its name this way shows `(unnamed session)`.

**Where do session names come from?**
A session answers to the name you give it with the `/rename` command or the `--name` flag. If you set none, Claude Code chooses one, and for an interactive session that is the name displayed in listings of running sessions.

**Why is the line with my own session's name gone?**
That first line is kept only if you typed the name at this terminal, using `--name` or `/rename` followed by the name, since you launched or last resumed the session.

**How do I make a name show up?**
At that session's own keyboard, run `/rename` with a name that isn't in use:

```text
/rename payments-api
```

**How can I tell that something was hidden?**
Whenever the output lists anything, it closes with a note that details were withheld.

**Is Claude missing the same information?**
No. What Claude sees when it looks for a session to message stays unchanged.